**Which old Rust SDK release do I pin for Claude 4.6 or lower on Bedrock?**

*In Python we pinned the Anthropic SDK to avoid the `2026-10-21` API version. What's the equivalent version for the Rust crate?*

There isn't one. The Anthropic Rust SDK has no version from before API version `2026-10-21`, so pinning can't solve this. Claude models numbered 4.6 or lower on Amazon Bedrock's `bedrock-runtime` endpoint don't support `2026-10-21` and can return a 400 error for it. To call them from Rust, set the client's `anthropic-version` header to `bedrock-2023-05-31`. Install the crate with its `bedrock` feature, along with `tokio`:

```bash
cargo add anthropic --features bedrock
cargo add tokio --features macros,rt-multi-thread
```